An owner reviewing a reply that turns down a refund is shown what the decision rests on and how to overrule it. Attached to the draft is a short note citing the policy under which the refund was declined, the help-centre article that supports the alternative remedy, and an offer to redraft should the owner want an exception. Anthropic's Small Business plugin models this note in `deny-refund-request.md`, the refund-denial example of its ticket-deflector skill, where the policy is a 60-day returns window.